`platform_memory_deleted` is the Claude Compliance API activity type for the deletion of an agent memory document. `GET /v1/compliance/activities` returns it as a `PlatformMemoryDeleted` object with `memory_id`, `memory_store_id` and an optional `workspace_id`. Its optional `memory_version_id`, such as "memver_01HX...", is the tagged ID of the memory version produced by the change, which here is the deletion tombstone. That ID links the event to the version history.